The trading desk at a coffee importer cannot afford to lose its Claude pricing add-on during market hours, so the developer is deciding when to release updates.

Timing matters when content scanning is on in a Claude Enterprise organization. For an unpinned organization-owned plugin, meaning one whose served version normally follows the newest, a version uploaded through the Plugins API is normally served at once. A version served at once can leave members without the plugin during its content scan and after a failed scan.

Publishing behaves differently: a version that a member or an administrator publishes into the plugin is served and pinned when the publish goes through. Pinning is permanent.

The developer can upload with `POST /v1/organizations/plugins/{plugin_id}/versions` outside market hours, or pin the plugin through the API. On a pinned plugin, a new API upload is stored and is not served until someone chooses it.